**Troubleshooting: a long Claude API tool conversation starts rejecting thinking blocks**

*Symptom.* An agent trims or rewrites its stored history, and later requests fail on `thinking` blocks, the blocks that carry Claude's reasoning.

*If the error includes `The block is bound to a different conversation`:* look for an async tool call that was still running when compaction at a token threshold took place. Editing or removing that call afterward is one cause of this error, though there can be others. Keep the call and its most recent result untouched in `messages`, which is spelled `Messages` in C# and Go. When further results arrive, add them as new blocks.

*If the error says that "`thinking` or `redacted_thinking` blocks in the latest assistant message cannot be modified":* a block was edited, moved out of order, or dropped from a run of blocks. Search every assistant turn, since the message's word `latest` doesn't limit where the change happened. Resend each turn in its original form, with its `redacted_thinking` blocks.

*If the error says "thinking blocks may only be in `assistant` messages":* the rewrite put a thinking block under the `user` role. Restore it to the assistant message that produced it.

*If none of these checks finds the cause:* open a support request. Support needs two items, the response's `request-id` header and the error message in full.